# True or false: four claims about operating a Case bucket

These claims concern Enterprise Frontier Safeguards (beta) on Amazon S3. The Case bucket holds Safety Cases, which are Anthropic's requests to investigate messages, together with Safety Notices, Transcripts of the messages, and your team's response files.

**"`s3:GetObject` on a prefix is enough to read it."**
False. A reader also needs `s3:ListBucket` on the bucket and `kms:Decrypt` on the bucket's key.

**"Reviewers read Transcripts, so they may list the whole bucket."**
False. `s3:ListBucket` should carry an `s3:prefix` condition that confines it to the prefix the person needs. Flagged messages live in `transcripts/flagged/`, while other parts of `transcripts/` can contain requests that produce no Safety Case. Prefix-level separation is also Anthropic's recommended way to keep prompts and responses away from people who only triage alerts.

**"Writing a response requires a key permission as well as a bucket permission."**
True. Beyond read access, a reviewer needs `s3:PutObject` on `review-responses/*` and `kms:GenerateDataKey` on the key. `kms:Decrypt` belongs to the read set and doesn't replace it.

**"Only certain values of `enforcement_action` deserve an alert."**
False. The field in a Safety Case file is either `null` or an object whose `type` names an action that Anthropic took before sending the case. Every non-null value should trigger an alert. In Python, with `case` as the parsed JSON file and `alert` as your own function:

```python
action = case["enforcement_action"]
if action is not None:
    alert(case["id"], action["type"])
```

A triage role can run this check, because the field is in `review-cases/` and requires no access to Transcripts.